Phase 3 of the claude-automation-recommender skill (claude-code-setup plugin, anthropics/claude-plugins-official) is the output of a recommendations report. The skill instructs Claude to include only 1-2 recommendations per category, choosing the most valuable ones for the specific codebase, and to skip categories that aren't relevant. Its template begins with a Codebase Profile listing type, framework and key libraries. Every recommendation carries a "Why" line. The template closes with "Want more?", inviting requests for additional recommendations in a category, and "Want help implementing any of these?", offering to set them up.